**Testing a custom channel in Claude Code**

A channel you are still building may not be on any allowlist, and during the research preview Claude Code's `--channels` flag accepts only allowlisted plugins. Testing such a channel, meaning your own MCP server that pushes events into a session, takes a different flag. Identify the channel either as `plugin:<name>@<marketplace>` or as `server:<name>`. An organization with `channelsEnabled` turned off blocks this route along with all other channels. The flag that takes those two forms is `--dangerously-load-development-channels`.